A hotel concierge agent uses two outside services. Without the local-events guide it is still helpful, but without the reservations system its answers are of little use. The developer wants different handling for each, and Claude Managed Agents (beta) leaves that choice to the application. When a Model Context Protocol (MCP) server is unreachable or rejects its credential, the session stays usable and emits a `session.error` event with the affected `mcp_server_name` and an error type.

Three responses are open to the developer: block further interaction, trigger a credential rotation, or let the session continue without that server's tools. Here the app might carry on when the events guide fails, pause the chat when reservations fail, and rotate the credential on an `mcp_authentication_failed_error`. The platform retries the connection at the next `session.status_idle` to `session.status_running` transition.